**Does our Claude Code gateway rollout cover the desktop app automatically?**

*We pushed managed settings with `ANTHROPIC_BASE_URL`, and terminal sessions go through our LLM gateway fine. I expected the desktop app to follow along, but I'd like to confirm before announcing it to the team.*

It needs its own delivery. The desktop app takes its gateway routing from its third-party inference configuration. To have desktop sessions route through the gateway too, deploy that configuration file through MDM in addition to the managed settings you already pushed. A rollout that covers both terminal and desktop users therefore ships two things: the managed settings and the desktop app's third-party inference configuration file.